The Kepler plugin's page in the Claude marketplace shows the kind of financial question that users can ask through Claude. One of its examples is "compare AAPL and MSFT gross margins over the last 4 quarters." The prompt names two companies, one financial measure and a time span. Kepler answers such questions with citations, drawing on SEC filings, earnings transcripts and market data.